Provisioning a new workspace at Dmitri's fintech startup ends with two manual chores: attaching the account that the nightly build job runs under, and checking which such accounts are already attached. He wants his Rust setup tool to handle both for the company's Anthropic organization.

The Anthropic Rust SDK exposes a workspace's service accounts at `client.beta().organization().workspaces().service_accounts()`, a beta resource.

```rust
// add_params: ServiceAccountAddParams
client.beta().organization().workspaces().service_accounts().add(add_params)

// list_params: ServiceAccountListParams
client.beta().organization().workspaces().service_accounts().list(list_params)
```

`add` sends `POST /v1/organizations/workspaces/{workspace_id}/service_accounts` and, once awaited, returns a `BetaServiceAccountWorkspaceMember`. `list` sends `GET` to the same path and returns `Page<BetaServiceAccountWorkspaceMember>`. Dmitri's tool calls `list` first to see what the workspace has, then `add` for the account that is missing.